Sandboxes on Dmitri's home server can't reach the service that controls them, because his Docker runs without root. He asks whether anyone got this working. For the `openshell/` demo in anthropics/claude-quickstarts, the runbook reports a fix from the one rootless Docker host tested. In the NVIDIA OpenShell gateway's `gateway.toml`:

```toml
[openshell.drivers.docker]
grpc_endpoint = "https://10.0.2.2:17670"
```

Then `10.0.2.2` goes into the server certificate:

```
openshell-gateway generate-certs --output-dir ~/.local/state/openshell/tls --server-san host.openshell.internal --server-san 10.0.2.2
```

That command logs `server TLS certificate refreshed for current SAN set`. After a restart, which stops every running sandbox, the gateway stays bound to `127.0.0.1`.

The fix may not carry over to Dmitri's machine. `10.0.2.2` reaches the host only when slirp4netns runs without `--disable-host-loopback`, and Docker's stock `dockerd-rootless.sh` normally passes that flag. That case is untested.